Zoom Meeting SDK events cover four kinds of activity, according to the guide "Retrieve Meeting Details and Subscribe to Events" in the partner-built Zoom plugin from anthropics/knowledge-work-plugins: participant, audio/video, chat and recording events. The guide gives in-meeting UI updates as their use case. It describes Zoom webhooks and WebSockets as covering meeting lifecycle and participant events, with backend processing as their use case.